**Pairing session: "But my code never edits history"**

Ines and Tom are debugging an agent that calls `claude-mythos-5-2` through their company gateway and uses the MCP connector.

**Tom:** We keep failing the prefix check. What is it testing?

**Ines:** Claude Mythos 5.2 has preserved thinking, so any request that returns thinking blocks is checked. It fails when `system`, `tools` or an earlier message changed after a block was produced, or when a block between others was dropped or moved.

**Tom:** I wrote it append-only. Assistant turns go back exactly as received, even thinking blocks with empty text. `system` and `tools` are built once per conversation. Updates are new messages at the end, and they stay there.

**Ines:** Those are the three habits, but they cover you only if nothing rewrites the request on its way. Have you seen what the gateway forwards?

**Tom:** No, I only log what we hand it.

**Ines:** Compare the two. That advice holds for any library, proxy or gateway in the path.

**Tom:** And if they match?

**Ines:** Then look at MCP. Code that uses the MCP connector has an extra duty, which is pinning each server's tool list.

**Tom:** We haven't pinned anything. There's also a planned feature where our code gains tools when another MCP server connects mid-conversation. I was going to extend `tools`.

**Ines:** That would fail the check too, as would removing a tool or rewording one. Leave `tools` as you first built it, and add or remove tools in a system message.

**Tom:** So the order is to diff the gateway's output, pin the tool lists, and redesign that feature.